The "Keyboard Navigation" scenario, number 10 in Canopy's `BUILD_PLAN.md` (archived repository anthropics/riv2025-long-horizon-coding-agent-demo), tests these shortcuts in the Canopy project management app:

- ? opens the shortcuts reference.
- Escape closes a modal or panel.
- C creates an issue, and Cmd+Enter submits it.
- G then B goes to the Board.
- Arrow keys move between cards.
- Enter opens issue detail.
- M assigns the issue to the current user.
- / focuses the filter input.
- Cmd+[ collapses the sidebar, and pressing it again expands it.